**Q: I set `strict: false` in my Claude Code marketplace entry, thinking it would relax the rules and let me add a few skills to a plugin. Now I get `has conflicting manifests`. What happened?**

`strict: false` does the opposite of what you expected here. When a plugin has its own `plugin.json` and the marketplace entry sets `strict: false`, declaring any of `commands`, `agents`, `skills`, `hooks`, `outputStyles`, or `themes` in the entry is a conflict. The plugin then fails to load with:

```text
Plugin <name> has conflicting manifests
```

To add skills from the entry, leave `strict` unset or set it to `true`, its default; Claude Code then appends the entry's `skills` to the manifest. To keep `strict: false`, remove those component fields from the entry.